A construction firm has finished a bridge project, and its platform engineer is clearing out the two groups that were used for the project team in Claude Enterprise. One had been made by a script, the other provisioned by the firm's identity provider. The Claude platform's organization API removes an RBAC Group with Delete RBAC Group:

```
DELETE /v1/organizations/rbac_groups/{rbac_group_id}
```

The engineer substitutes the group's ID for `{rbac_group_id}`. The second group runs into a restriction. Groups provisioned by an identity provider have the source type `"scim"`, and they cannot be deleted via the API while a directory is connected. As long as the firm's directory stays connected, this endpoint will not remove that group. The script-made group has the source type `"direct"`, so this particular limit does not cover it.